**I'm new to all this and curious: when Spotify built its own coding agent, did it learn anything about what helps an agent work well?**

It did, and the lesson concerned standardization. In building Honk, its background coding agent on the Agent SDK, Spotify learned that the standardization that makes engineering teams effective also makes agents effective. In other words, the company found that human teams and agents benefit from the same thing. Niklas Gustavsson, Chief Architect & VP of Engineering at Spotify, shared this finding in a Code with Claude session, together with an account of how Honk was plugged into the Fleetshift migration platform and the Backstage software catalog.